**Q: How many tools in the Pega Blueprint connector, and what are they called?**

Just one. The Pega Blueprint listing in the Claude marketplace on claude.com shows a single entry under its tools, named `Create_Blueprint`. Pega Blueprint is an AI-powered application design tool, and the connector makes its generation engine available to Claude via MCP. The listing explains that generation happens through a single tool call: a user describes the application they want, and Claude calls the Blueprint tool to produce the full design in one step.